**Questions and answers on FDA-Clinical-Protocol-Template.md**

The answers below concern the protocol template in the clinical-trial-protocol skill of Anthropic's anthropics/healthcare repository.

*How large is a Phase 2 study?*
The template quotes 21 CFR 312.21: usually "no more than several hundred subjects." Such studies are typically well controlled and closely monitored. They evaluate a drug's effectiveness for a particular indication in patients who have the disease or condition under study, and they determine common short-term side effects and risks.

*What changes in Phase 3?*
By the same regulation, Phase 3 trials are expanded, may be controlled or uncontrolled, and come after preliminary evidence suggesting effectiveness. They usually include several hundred to several thousand subjects. Their purpose is to collect the additional effectiveness and safety information needed to evaluate the overall benefit-risk relationship and provide an adequate basis for physician labeling.

*Should product documents be cited?*
Yes. The References part asks for citations to the manufacturer's Investigator's Brochure, package insert and device labeling, each with date accessed, version number and source.

*Where does a requirement go if no heading covers it?*
It goes in 10.2, Additional Considerations, which takes items such as particular institutional or Institutional Review Board requirements.

*Which plan, form and analysis abbreviations are predefined?*
The list includes CMP (Clinical Monitoring Plan), SAP (Statistical Analysis Plan), MOP (Manual of Procedures), SOA (Schedule of Activities), CRF (Case Report Form), eCRF (Electronic Case Report Forms) and DCC (Data Coordinating Center). It also has ITT (Intention-To-Treat), ANCOVA (Analysis of Covariance), LSMEANS (Least-squares Means), SOC (System Organ Class) and MedDRA (Medical Dictionary for Regulatory Activities).